Nobody at the craft-brewery software company remembers exactly which machines held access a month ago, and a month-old backup has just been restored. The admin wants a complete inventory before deciding what to cut off.

In self-hosted Claude Managed Agents, workers authenticate with environment keys, and a restore returns those keys to their state in the backup. The `list-keys` command of `cma-server-admin` shows the keys of one environment. First, `ant beta:environments list` supplies the environment IDs. Then, from the old archive's top directory, the admin passes each ID as `-env`:

```bash
echo "$ANTHROPIC_API_KEY" | ./cma-server-admin list-keys \
  -base-url http://127.0.0.1:8400 -env env_01595EKxaaTTGwwY3kyXdtbs \
  -key-file - -all
```

The command has to be repeated for every environment in the list. With the results in hand, the admin can spot keys that need revoking again and keys that have gone missing.